Four attributes on the Claude for M365 add-in's `agent.tool_execution` span identify a tool call for a custom OpenTelemetry collector (Claude Enterprise or direct-provider deployments):

- `tool_name`: the tool identifier, for example `get_cell_ranges` or `execute_office_js`. MCP connector tools appear as `mcp_tool`, and any other name that is not one of the add-in's own tools appears as `unknown_tool`.
- `tool.id`: the unique invocation ID.
- `tool.caller`: `direct` when the add-in runs the tool, `server_tool` when the model provider does.
- `tool.owner`: `first_party` for built-in tools, `third_party` for MCP connector tools.